**An uploaded file missing after an import**

After moving data from Claude for Government Web into Claude Desktop, a member may find that a chat or project arrived while one of its uploaded files did not. The file name's ending can explain it. Release 2026.11.05.1 of Claude for Government changed the import to skip one kind of upload that network filters may block: files with names ending in `.wfm`.